**When is it safe to remove the old roles?**

Remove them only if no other bucket uses them, and only after you have deleted the storage destination and gone through **Connect storage** again with a new bucket name and the dialog's file or values. Terraform users do this in a new folder, never applying in the earlier one. The unused bucket can go last. This cleanup applies to an Enterprise Frontier Safeguards (EFS, beta) bucket that never passed **Test setup** and has fixed role names such as `anthropic-efs-ingest`, the mark of an earlier setup file. Anthropic won't accept that new bucket, even with altered roles.